Amara runs a small company that sells scheduling software to hair salons. She wants to add Claude-written appointment reminders for her paying customers. Her Claude Console organization is set up, and this morning she finished buying credits for it. Now she wonders whether she can put Claude into a product that she charges money for.

She can. Once usage credits have been purchased for a Claude Console account, the Claude API is ready to be used in a commercial application. Usage credits are the prepaid balance added after filling out information about the organization and use case and entering payment details. Amara has done that, so her developer can build the reminders on the Claude API. If the company later needs custom rate limits, monthly invoicing, or hands-on support, she should contact Anthropic for further information.